**Can the logs tell me if someone had Cowork set to skip approvals when a tool ran?**

Yes. Read `permission_mode` on the `tool_decision` event in Cowork's OpenTelemetry export, a Team and Enterprise feature. It records the permission mode that was active when the call's permission check began. The values differ from the labels that users see, for example:

| `permission_mode` | Label in Cowork |
| - | - |
| `"default"` | **Manually approve** |
| `"auto"` | **Automatically approve** |
| `"bypassPermissions"` | **Skip all approvals** |

**Automatically approve** is Cowork's label for Auto mode. For your case, filter on `"bypassPermissions"`. Claude Desktop 3.1623.0 and later send this attribute.